**Seeing a Plugin's contents, scan result and creator**

The sample Create Plugin response in the Claude Enterprise Plugins API shows three pieces of detail about a Plugin. A skill called `"review-pr"` appears as an entry with `name`, `type` (`"skill"`) and `description` in the `components` array. A scan with `status` `"completed"`, `assessment` `"warn"` and `reason` `"credential_exposure"` appears under `content_scan`. A creator of type `user_actor`, identified by `user_id` and `email_address`, appears under `created_by`. Each of these three fields can also be null.